Before closing an onboarding ticket, a solutions engineer named Mei wants proof that her customer's own Cloud Storage bucket is actually in use for European traffic to Claude on Google Cloud's Agent Platform.

She can read this from the user profile's Google-managed data controls in the Claude API. She calls `GET /v1/user_profiles/{user_profile_id}/providers/google/data_controls`, a beta endpoint that requires `google-managed-data-controls-2026-09-01` in the `anthropic-beta` header, and checks the `eu` entry of `storage.status`, the per-region status of the customer-owned storage control.

A status of `type: "active"` (`BetaGoogleManagedStorageRegionActive`) means the configured bucket passed verification and the region applies it. The status object has three more fields: `effective_bucket`, the bucket that the region applies now, given by `bucket_name` and `project_number` (or `null`); `failed_checks`, the checks that the latest reported daily verification failed; and `validated_at`. Mei compares `effective_bucket` with the bucket her customer set up.